**Q: I drafted an onboarding email that tells customers to paste our organization ID and their user profile ID into the AWS commands for their EFS bucket. A teammate says that paragraph is unnecessary. Who's right?**

Your teammate is. For a customer-held bucket under Enterprise Frontier Safeguards (EFS), the commands in the Create in AWS step of the **Connect storage** dialog box come with both values already in place: your platform's organization ID and that customer's user profile ID. The customer doesn't need to add them by hand. What the email should say instead is that the customer runs only the file from that step, and not the review-only CloudFormation or Terraform copies in Anthropic's documentation, which fail **Test setup** if deployed.